Two threads in a Claude Managed Agents (beta) session can both show an agent's snapshot in `agent` and still have different origins. The coordinator may have delegated one to an agent on its roster, while a dynamic workflow run created the other for an agent in `workflows.predefined_agents`. A single field settles the question, and it appears both on the thread and on the `session.thread_created` event that announced it. The field is `null` for the delegated thread and holds the run's identifier for the run's thread. Its name is `workflow_run_id`.